**`BetaRunnableTool` as PHP's route to memory**

`BetaRunnableTool` is the PHP SDK's generic tool wrapper. For the Claude API memory tool, which persists Claude's files across conversations, it wraps the handler closure that you write. Go and Ruby differ: neither SDK has a memory helper, so Anthropic's examples in those languages run the tool-use loop directly. The application reads the `tool_use` block that ends Claude's reply, performs the memory operation, returns a `tool_result` block, and sends the conversation again.